**Member-added connectors and plugins in Claude Desktop**

The **Member-added connectors** setting in Claude for Government, on the **Connectors** card of the **Config** page, also governs connectors that are delivered inside plugins in Claude Desktop. A plugin's connector can connect only when the setting is **Any connector**, or when it is **Only these** and the connector is listed. In Chat and Cowork, that listing is by server URL. The default value is **None**. The setting needs Claude Desktop 2.2553.0 or later and takes effect once the agency has the **Claude Code** section.